**Whole assistant message: the rule for returning tool results**

The assistant message that contains a tool call goes back to the Claude API whole, together with the tool result, when thinking is in use. Claude is continuing the same response, so it needs the reasoning that produced the call. An unchanged message lets Claude pick up from that reasoning. Removing all of its thinking blocks makes Claude lose the reasoning, and this loss occurs even when the API reports no error.